Four situations force a verifier to refuse a checkpoint it just fetched for the beta Access Transparency log: a required key is absent from the served key set, a required key has no signature line, its signature does not verify, or the set of required keys is empty (as when none of the algorithms is supported). Telling whether a key signed takes a lookup. Among the lines named for your origin, decode and compare the first 4 bytes; the rest is verified with `public_key`. The value those 4 bytes must equal is the key's `key_hash`.